**Which config file applies after enabling mock sign-in on self-hosted Claude Managed Agents?**

*I switched my Compose stack over to the mock SSO provider to get the console. I still edit `compose.config.yaml` for server settings, correct?*

Not in that setup. Once the stack runs with `docker-compose.oidc.yml`, make server setting changes in `compose.config.oidc.yaml` and leave `compose.config.yaml` alone. After saving, restart the server container:

```bash
docker compose restart cma-server
```

Run the restart in a terminal where the Compose file list is set. The variable holds only for the terminal that exported it, so in a fresh one run this line first:

```bash
export COMPOSE_FILE=docker-compose.yml:docker-compose.oidc.yml
```